**Tool `permission_policy` in `anthropic_beta_agents`**

A tool's `permission_policy` in the Anthropic Terraform provider's `anthropic_beta_agents` data source is a nested schema with three read-only attributes: `always_allow`, `always_ask` and `auto`. The same shape recurs in the `write` tool config, the `default_config` of `agent_toolset_20260401`, custom tools and MCP toolset configs. The provider is in public beta.

```
permission_policy
  always_allow  (Attributes, read-only)
  always_ask    (Attributes, read-only)
  auto          (Attributes, read-only)
```